`name@inline` is a target form for `claude plugin eval` in Claude Code. It runs every eval case of a plugin folder that you load with the `--plugin-dir` flag. The `name` part is the name written in that plugin's `plugin.json` manifest.

```bash
claude --plugin-dir ./src plugin eval my-plugin@inline
```

This target requires Claude Code v2.1.349 or later, which is newer than the v2.1.269 minimum for plugin evals in general.